Seeing a Workspace's retention setting in the Claude Console without being able to edit it is the expected experience for Workspace members who lack one of three organization roles. In a Claude API organization on zero data retention, turning on 30-day retention for a Workspace takes someone with the Admin, Owner, or Primary Owner role.